Halfway through setup, Fatima, a privacy counsel, is asked for a past impact assessment. The file is on a colleague's laptop, and she worries the interview will either stall or roll on without it.

The cold-start-interview skill, which configures the ai-governance-legal plugin in Anthropic's claude-for-legal repository, separates quick A/B/C picks from questions that need typing, a description or a document. For the second kind, it tells Claude to say "This one needs a typed answer — I'll wait" and not to move on until the user responds.

For uploads or shared documents, Fatima has three choices: paste the contents, share a file path, or say "skip for now." If she skips, the gap is flagged in her practice profile, the configuration file that the interview writes, so she can fill it in later.